The Chatway customer support plugin for Claude, listed as "Omnichannel Customer Support - Chatway", lets users reply to customers across five channels, according to its Claude marketplace listing. Those channels are website live chat, WhatsApp Business, Facebook Messenger, Instagram DMs (direct messages) and email. The listing says that replies across all of them happen in one shared inbox.